A deployment pins an agent version, so edits to the files of the Sentry triage quickstart for Claude Managed Agents need to be published as a new version and the deployment re-pinned, which happens through `deploy.py`. Running `./agents/setup.sh` again takes care of both. Should its `ant apply` step answer with `refusing to apply`, Claude is instructed by the quickstart's CLAUDE.md to put the reason in front of the user first, ahead of any use of `--force`.